Claude Security connects its findings to Claude Code: from a finding, you can move into a Claude Code session and generate a targeted fix for that vulnerability. Claude Security also tracks fixes. It checks open findings against the code that changed and marks them fixed when the fix lands. The capability is available in beta for users on Enterprise plans.